**"Projects moved to you" and ownership in a bulk Claude Design move**

"Projects moved to you" is a list Claude shows to the organization owner, usually the Primary Owner, who receives standalone Claude Design projects whose owners have left the organization. Otherwise, when many projects move to Claude at once, most keep their owner, and private projects remain private. Items that can't move stay in the standalone version, and the results explain why. Download those items before December 14, 2026.